How recent a Claude model's dependable knowledge is can be read from one date, the point through which that knowledge is most extensive and reliable. Anthropic calls it the reliable knowledge cutoff. October 2026 is the value for Claude Sonnet 5.6 and Claude Opus 5.6, while June 2026 is the value for Claude Haiku 5.5 and Claude Fable 5.2. For Claude Fable 5.2, June 2026 serves as the training data cutoff too.